**Is the file mounted in my AKS pod the token that I send to Anthropic?**

*I registered our Entra tenant as the issuer for the Claude API and turned on Entra Workload Identity. There's a token at `AZURE_FEDERATED_TOKEN_FILE`, so I assumed it goes straight to Anthropic.*

Not on the Entra path. That file holds a Kubernetes-projected service account token signed by the cluster's OIDC issuer, not by Entra. The pod performs a two-hop exchange at runtime. In the first hop, it sends the projected token to Entra's token endpoint as a federated `client_credentials` assertion and receives an Entra access token. In the second, it exchanges that Entra token at Anthropic's `POST /v1/oauth/token` for an Anthropic access token. Presenting the projected token directly is a separate setup that registers the AKS cluster's OIDC issuer with Anthropic.